**A coworker says his SSH sessions in Claude Desktop stay signed in for a month. Does everyone get that, and where can I check?**

Not everyone does. With a Claude account, Claude Desktop signs Claude Code in on the remote machine, and some plans and organizations get a version of that sign-in that lasts up to 30 days. If yours qualifies, the longer sign-in arrives the next time you sign in to Desktop with an SSH connection saved. There is nowhere to confirm it, because Desktop doesn't show whether you have the longer sign-in. Before leaving a task unattended, follow the usual renewal precautions instead of counting on 30 days, since a task waits or stops when the sign-in expires.